# Listeners in the Claude Agent SDK email-agent demo

The email-agent demo in the anthropics/claude-agent-sdk-demos repository lets its agent write small TypeScript scripts, called listeners, that run when something happens in the mailbox. The agent gains this ability from text added to its system prompt. That text tells it to use the Write tool to create a TypeScript file in `agent/custom_scripts/listeners/` and to export a `config` object and a `handler` function from it. The listener then activates automatically.

The pattern given to the agent looks like this:

```typescript
import type { ListenerConfig, Email, ListenerContext } from "../types";

export const config: ListenerConfig = {
  id: "unique_id",
  name: "Listener Name",
  enabled: true,
  event: "email_received"
};

export async function handler(email: Email, context: ListenerContext): Promise<void> {
  if (!email.from.includes("example@email.com")) return;

  await context.notify("Notification message", {
    priority: "high"
  });

  await context.starEmail(email.messageId);
  await context.markAsRead(email.messageId);
}
```

The `config` names the event, while the handler decides which emails matter. The `event` field takes one of six values:

| Event | Fires when |
|---|---|
| `email_received` | a new email arrives |
| `email_sent` | the user sends an email |
| `email_starred` | an email is starred |
| `email_archived` | an email is archived |
| `email_labeled` | a label is added to an email |
| `scheduled_time` | a time-based (cron) trigger occurs |

A handler acts through its second argument, the `ListenerContext`. It shows a message to the user with `notify(message, options)`. It changes an email with `archiveEmail(emailId)`, `starEmail(emailId)`, `unstarEmail(emailId)`, `markAsRead(emailId)` and `markAsUnread(emailId)`, and it manages Gmail labels with `addLabel(emailId, label)` and `removeLabel(emailId, label)`. For analysis by Claude, it has `callAgent<T>(options)`. In the code above, the value passed as the email ID is `email.messageId`.